A grocery delivery service runs its Claude Enterprise MCP tunnel on Kubernetes through Helm, so Claude can check stock levels. A platform engineer needs to know which listed certificate the cluster trusts, but dumping the secret shows only an unreadable encoded string.

On a Helm install, the certificate authority (CA) certificate is stored base64-encoded under the `ca.crt` key of the secret `mcp-tunnel` in the `mcp-tunnel` namespace. This command decodes it and prints its SHA-256 fingerprint:

```bash
kubectl -n mcp-tunnel get secret mcp-tunnel -o jsonpath='{.data.ca\.crt}' | base64 -d |
  openssl x509 -noout -fingerprint -sha256 | cut -d= -f2 | tr -d : | tr A-F a-f
```

The 64 hexadecimal characters identify the install's CA under **Certificates** on the tunnel's page. An install with another name uses that name in place of `mcp-tunnel`. Installs with their own server certificate use a separate command, and releases before 3.0.0 get the fingerprint from the Anthropic account team.